A developer sending a batch of images or a long PDF to the Claude API in one request can run out of allowance before running out of tokens. One request can include up to 100 images or PDF pages when the model has a 200k-token context window, and up to 600 otherwise. Large documents and numerous images also add bulk, so the constraint reached ahead of the token limit may be the API's request size limits.